`tag_key_not_list` is an HTTP 400 project tag error in the Claude API's beta. It means the tag key accepts any value, and as a result the API does not list the key's values or add values to it. An owner can change this by switching the key to a list in claude.ai's settings.

```
error_code: "tag_key_not_list"
details: BetaTagKeyNotListErrorDetails
```